**Decision guide: which Claude Enterprise seat model is my organization on?**

Claude Enterprise billing rules depend on the seat types that an organization holds, so identify those first. Open Organization settings > Organization and access and read the seat names.

**You see Chat and Chat + Claude Code.** Your organization is on a usage-based Enterprise plan with two legacy seat types, each priced differently. Only organizations provisioned with them before the transition to the single Enterprise seat have them, and new Enterprise contracts cannot include them.

**You see "Standard" and "Premium".** Your organization is on the older seat-based plan. Standard and Premium are also legacy types. They survive only in organizations that were provisioned with them before the transition to usage-based billing, and they are not offered on new contracts.

**You recently signed a new Enterprise contract.** Your plan uses the single Enterprise seat, the current model for all new Enterprise plans. One seat type covers everyone, and it includes Claude Code, Cowork, Chat and more. Its fee pays for access only, and token consumption is billed separately.

The two legacy cases are easy to confuse because both involve a pair of seat names. The difference is the billing model behind them: Chat and Chat + Claude Code belong to usage-based plans, whereas Standard and Premium belong to seat-based plans.

A buyer planning a new contract has no choice to make among these. A request for chat-only seats, or for a mix of Standard and Premium seats, cannot be met, because new contracts come with the single Enterprise seat. If you still cannot tell which plan type you have, ask the person who set up the account or your Anthropic account manager.